Structured JSON output is the way a Claude Code hook gets finer control than exit codes allow. Exit codes alone let a hook, a user-defined command run at a lifecycle event, either block or stay silent. For anything more, the hook exits 0 and prints a JSON object to stdout. Choose one approach per hook: exit 2 with a stderr message to block, or exit 0 with JSON.